**Q: I hold several patents. If I sign the claude-tag-plugins CLA, does Anthropic get a license to all of them?**

No, the grant is limited. Section 3 of the claude-tag-plugins Individual Contributor License Agreement (CLA) v2.2 applies only to patent claims licensable by you that are necessarily infringed by your Contribution alone, or by its combination with the Work to which you submitted it. "Work" means the products Anthropic owns or manages.

For those claims, you grant Anthropic and recipients of software it distributes a perpetual, worldwide, non-exclusive, no-charge, royalty-free patent license. It is irrevocable except as Section 3 itself states. The license lets them make, have made, use, offer to sell, sell, import, and otherwise transfer the Work.